**Which edits should I avoid when combining async tools with preserved thinking on the Claude API?**

Async tools are slow calls answered at once with `status: "running"` and completed by a later result. Edits that can fail the preserved-thinking prefix check include these:

- Adding the wait tool entry, or editing it.
- Editing a result that comes before a response containing a thinking block.
- After a compaction summary, dropping or editing a call that was still running at that point.
- After a compaction summary, dropping or editing that call's latest result from before it.

Treat the list as examples, since other edits may fail too. Sending running results and late results passes the check. The consequence of a failure varies by model.